**v2.1.331 and v2.1.347: two thresholds for skills in Claude Code**

Version v2.1.331 is new enough to load skills from an MCP server that isn't a claude.ai connector, such as one added directly with `claude mcp add`. It is too old for skills from a connector added on claude.ai, which need v2.1.347 or newer. Both numbers are Claude Code versions, both apply only in supported setups, and both concern Skills over MCP, the feature by which MCP servers supply skills to Claude.